**Memo to a budget owner: reading cost figures from a Claude optimization project**

The engineering team is searching, with an eval, for a cheaper way to run our Claude-powered app at the same or better quality. Four points will help you read their numbers.

First, ask which pricing basis a figure uses. The basis has three parts: the price sheet, whether the accounting is cache-adjusted, and promo or standard rates. It is locked and stated at the start. One run can be reported at costs several times apart on different bases. Cached input is billed well below fresh input, at a price that differs by model, so a flat accounting and a cache-adjusted accounting separate quickly when most input comes from the cache.

Second, expect some options to be dropped without a test. Arithmetic on paper with the rate card comes before any eval spending, and it can rule out entire configurations with no runs at all.

Third, check that cost appears in the plan you sign. Optimizers pursue the registered goal only, and one measured search that registered quality alone ended with each deliverable costing 75% more. The sign-off should contain the adoption gates: held-out quality within a named band, cost lower by more than a registered margin, and the predicted mechanism visible in the measurements.

Fourth, be cautious with savings claimed for a difficulty router, a component that predicts how hard a request is and picks a model accordingly. Tested on hard cases alone, it sends everything to the big model and adds routing overhead for no benefit. Its savings exist only across the full traffic distribution, and they are paper figures until the predictor has been tested.